**Which issuer value an incoming JWT must match**

An incoming JSON Web Token (JWT) has to match a federation issuer's `iss` claim value exactly. In the Anthropic Terraform provider, that value is readable as `issuer_url` on every item that the `anthropic_federation_issuers` data source returns. Two other attributes on the same item identify the issuer: the admin-chosen slug appears as `name`, and the issuer's tagged ID appears as `id`.